**How do I find everything that needs touching before an `anthropic` 1.x upgrade?**

*Big Python repo, old `anthropic` 0.x code scattered around. Do I read every file?*

Search instead. The surface affected by the `anthropic` Python SDK's move from 0.x to 1.x has recognizable names, so literal-string searches find the call sites:

```bash
rg -n -F "with_raw_response"
rg -n -F "completions.create"
rg -n -F "compaction_control"
rg -n -F "AnthropicBedrock("
```

Run one search per signal string, and exclude virtualenvs, `.git`, build output and vendored code. Save the list of hits, because it has two jobs. While you edit, it is your checklist. When you finish, run the same searches again to verify the work. Once 1.x is installed, `pyright` or `mypy` output makes a good cross-check, since a type checker flags nearly all of the required edits.